An email triage service written in C# reads the headers of each Claude API reply for its diagnostics. To do that, its developer switched to the `WithRawResponse` prefix, which makes a call in the Anthropic C# SDK return headers, status code and raw body. The rest of the service still expects a typed message, and the developer has started parsing the body manually.

Manual parsing is unnecessary. A non-streaming raw response has a `Deserialize()` method that turns it into an instance of a C# class:

```csharp
using System;
using Anthropic.Models.Messages;

var response = await client.WithRawResponse.Messages.Create(parameters);
var headers = response.Headers;
Message deserialized = await response.Deserialize();
Console.WriteLine(deserialized);
```

With `client` as an `AnthropicClient` and `parameters` as a `MessageCreateParams`, one request supplies both the headers and the `Message`. `Deserialize()` applies to non-streaming responses. A streaming raw response uses `Enumerate()`.